**Q: Confused about where Claude Code fits. Do the Opus 5.6 prompting patterns go into Claude Code, or does Claude Code help me use them?**

Claude Code helps you use them. The Claude Opus 5.6 prompt patterns are for applications that call the Claude API directly. Claude Code builds its own requests and prompts, so you don't need to add these prompts to Claude Code itself.

It can, however, update your application's prompts. Run this in Claude Code:

```text
/claude-api update my prompts for claude-opus-5-6 using https://platform.claude.com/docs/en/build-with-claude/prompt-engineering/prompting-claude-opus-5-6. Only fix behavior that I confirm.
```

The last sentence limits edits to behavior you confirm. That matches the recommended migration approach of keeping Claude Opus 5.5 prompts and changing them only where you see a described behavior.